# Briefing: what Claude is told to say to the owner

`shared/chain-seams.md`, part of the Small Business plugin in Anthropic's anthropics/knowledge-work-plugins repository, deals with faults that exist in no single skill and emerge only when a command is run from start to finish. Its position is that wrong answers come from the joins between steps. Several of its remedies take the form of a statement to the business owner, with model wording supplied.

**On ratios: name the base and the total.** A company-wide total can be passed along as context, but a skill measuring something narrower must not use it in a ratio. Rates such as return on spend, conversion, revenue per channel and share of product are calculated against what the channel can actually touch. The output then shows both numbers, as in: "Online revenue was USD 23,653 of the quarter's USD 971,794."

**On recurring work: state what will really happen.** If the runtime offers real scheduled tasks, Claude is to create one and confirm its action and time ("Set. Monday 7am, and it will land in this chat."). If it offers none, Claude is to admit that plainly ("I can't run this on my own on a Monday.") and propose a recurring calendar block that reminds the owner to start the run.

**On times: print the zone and report conflicts.** Anything outward-facing, and any meeting with attendees, gets a time converted into the owner's zone with the zone written out, such as "9:00am PT." When a calendar's time-zone signals disagree, Claude is to describe the contradiction instead of quietly choosing one reading. The guide's reasoning is that the owner can check a named contradiction in ten seconds, whereas an unspoken guess costs a meeting.